Preparing a polished demo for a conference or a customer meeting is work that Jess Yan has given to an agent. Starting from prebuilt templates, it tailors the result to the audience, drawing on an event deck, branding assets and demo GitHub repos. Yan, who is the product manager for Claude Managed Agents, built it on that product and calls the use case demo building in her article "Product development in the agentic era."